**After acceptance, look in the Console**

Adding cloud resources comes next for a Claude Platform company that uses Enterprise Frontier Safeguards (EFS), a beta program, whereas a company using nothing but Enterprise Data Controls can go without its own storage bucket. Either way, the company first wants confirmation that accepting the EFS terms granted access. That confirmation is at platform.claude.com/settings/programs, the **Programs** page of the Claude Console, in the form of the word **Configure**.